`AskUserQuestion`, the Claude Code tool that asks the user multiple-choice questions, can be answered from a `PreToolUse` hook. The hook returns `"allow"` with an `updatedInput` containing the original `questions` and an added `answers` object, which maps each question's text to the chosen answer. This output picks `React`:

```json
{
  "hookSpecificOutput": {
    "hookEventName": "PreToolUse",
    "permissionDecision": "allow",
    "updatedInput": {
      "questions": [
        {
          "question": "Which framework?",
          "header": "Framework",
          "options": [{"label": "React", "description": "Component library"}, {"label": "Vue", "description": "Progressive framework"}],
          "multiSelect": false
        }
      ],
      "answers": {"Which framework?": "React"}
    }
  }
}
```